A moving company's dispatcher tool has the forecast in hand and a reply from Claude that asked for it. Its developer doesn't know how to assemble the next HTTP body.

In a Claude Messages API tool loop, the follow-up starts as a full copy of the first request. Two messages are then appended. The first has the role `assistant` and holds the `content` array of the first response. The second has the role `user` and holds a `tool_result` block, which carries the function's output.

In plain Python, with both JSON bodies parsed into dictionaries:

```python
second = dict(first_request)
second["messages"] = first_request["messages"] + [
    {"role": "assistant", "content": first_response["content"]},
    {"role": "user", "content": [{
        "type": "tool_result",
        "tool_use_id": call["id"],
        "content": forecast,
    }]},
]
```

Here `call` is the `tool_use` block from the first response, and `forecast` is the text the function returned.